LaunchNotes first used Claude in its core product announcements platform and, after seeing the impact there, chose it for Graph, its developer productivity solution. CEO Tyler Davis said in Anthropic's case study, "Without Claude, we might not have felt confident enough to take the bet on Graph." He also said, "Claude has literally enabled us, as a business, to attack an entirely new market opportunity."